"Session not found" is an error listed under "Join Session Failed" in the Video SDK troubleshooting reference of the Zoom plugin, a partner-built Claude plugin for Zoom integrations. The reference gives a topic mismatch as the possible cause when this error appears while joining a Zoom Video SDK session. Its solution is to verify that the topic matches exactly.